**Setting a channel default model in Claude Tag**

The channel default model is the model that new Claude Tag threads in a Slack channel start on. A user sets it by mentioning the channel in the request, and not only the thread:

```text
@Claude use Sonnet for this thread, and make it the default model for this channel.
```

Claude declines if an Owner or a Claude Tag admin has set **Channel member edits** to **Block** for that channel. In that case the user can still ask for the thread alone. Claude Tag runs on Team and Enterprise plans.